# Claude Managed Agents: a hosted agent loop

Claude Managed Agents is a suite of APIs for building and deploying agents at scale. A developer who uses it does three things. The first is to define agents, each with specific tools, a persona and capabilities. The second is to configure sandbox environments with the right packages and network controls. The third is to start sessions, which are individual runs of an agent, from the developer's own application.

Once a session starts, Claude carries out the task inside an isolated container. In that container Claude has full file system access, bash execution and web search.

## The loop underneath

The mechanism that drives a session is the agent loop, which has four steps:

1. Claude reasons about the task.
2. Claude calls a tool.
3. Claude reads the result of that call.
4. The cycle repeats until the job is done.

Developers who have built agents before have probably written this kind of loop themselves. Claude Managed Agents takes the same loop and hosts it on Anthropic's infrastructure, so the developer does not have to run it.

## Who does what

| The developer | Claude Managed Agents |
|---|---|
| Defines the agent's tools, persona and capabilities | Hosts the agent loop on Anthropic's infrastructure |
| Configures the environment's packages and network controls | Runs Claude in an isolated container with file system access, bash and web search |
| Starts sessions from an application | Repeats reasoning and tool calls until the task is finished |

In the Claude Console, Managed Agents appears in a section of its own.